**Is schema-shaped output guaranteed on every Claude API response?**

Not on every one. An invoice extractor that feeds each 200 response straight into a typed object can receive output that doesn't fit that object. The cause is a declined request, because the Claude API gives a refusal precedence over the schema set through structured outputs. The field that exposes this case is `stop_reason`. Reading it ahead of any parsing, and branching away when its value is `"refusal"`, keeps nonconforming output out of the extractor.